A product manager's dashboard tracks the public release pages of twenty software vendors, using a scraper that pastes page text into prompts. The web fetch tool on the Claude API (`/v1/messages` with `web_fetch`) can take over: fetched web content is returned in the API response.

In the Messages API, the tool is eligible for zero data retention (ZDR) but not for HIPAA readiness. Versions `web_fetch_20260209` and later use dynamic filtering, which relies on code execution, so by default they are not eligible for Legacy ZDR or the beta Enterprise Frontier Safeguards (EFS) ZDR. This setting on the tool turns dynamic filtering off:

```json
"allowed_callers": ["direct"]
```

The vendors' sites are a separate matter. Website publishers might retain request data, such as fetched URLs and request metadata, according to their own policies.